**Our admin is in another time zone. Could I request Bedrock ZDR access tonight and let her finish in the morning?**

Neither time limit stretches that far, so schedule a slot together. In the setup of zero data retention (ZDR) on Amazon Bedrock, a 10-minute window starts when AWS opens the Anthropic Verification Portal. An admin who can accept the terms has to link the AWS account in that browser before it ends. If the 10 minutes run out, you request access in AWS again.

Because your admin is a different person, use the AWS CLI route, which gives you a link to send her. That link works for an hour, so one created tonight would be useless by morning. Request access once she confirms that she is ready.